A design-systems lead is writing the short summary at the top of her Claude Code plugin skill and starts it with "Use this skill when you want to". A teammate says that wording is wrong, and she asks what to write instead. The summary is the `description` field in the YAML frontmatter of SKILL.md, and the skill-development skill in Anthropic's plugin-dev plugin says that it must use third person.

Correct:

```yaml
description: This skill should be used when the user asks to "create X", "configure Y"...
```

Incorrect:

```yaml
description: Use this skill when you want to create X...
description: Load this skill when user asks...
```

The field deserves care because `name` and `description` determine when Claude will use the skill. She opens with "This skill should be used when the user asks to" and follows it with exact phrases her users would say.